**Reference Card: What Goes In and Comes Out of Each Tool Runner Call (Go)**

`BetaToolRunner`, a beta feature of the Anthropic Go SDK, carries a tool use conversation with Claude from the first request to the final reply. It is recommended over a manual loop, in which your own code drives that conversation. Two imports are involved:

```go
import (
    "github.com/anthropics/anthropic-sdk-go/v2"
    "github.com/anthropics/anthropic-sdk-go/v2/toolrunner"
)
```

The second package, `toolrunner`, is where tools are constructed. A program then makes three calls in order.

| Step | Call | Accepts | Returns |
|---|---|---|---|
| 1. Define | `toolrunner.NewBetaToolFromJSONSchema` | name, description, handler | the tool and an error |
| 2. Create | `client.Beta.Messages.NewToolRunner` | `[]anthropic.BetaTool`, then `anthropic.BetaToolRunnerParams` | the runner alone |
| 3. Run | `runner.RunToCompletion` | a context | `*BetaMessage` and an error |

**Notes on step 2.** This is the one call with no error to check, so assign it to a single variable. The tool slice is an argument of its own and does not go inside the message parameters.

**Notes on step 3.** `RunToCompletion` continues until Claude has produced its final response. The message's `Content` is a `[]BetaContentBlockUnion`, where each element may hold one of several block kinds. Find out which kind you have before touching its fields:

```go
message, err := runner.RunToCompletion(context.Background())
if err != nil {
    log.Fatal(err)
}
for _, block := range message.Content {
    switch block := block.AsAny().(type) {
    case anthropic.BetaTextBlock:
        fmt.Println(block.Text)
    }
}
```

**When to write the loop yourself.** A manual loop is the choice when a person must approve a tool call first, or when you need custom logging or conditional execution.